A QA engineer sets a general effort level of `low` in her Claude Code user settings, then notices Opus 5.5 still running at `high`. She suspects her edit was ignored. Opening `~/.claude/settings.json`, she finds both of these:

```json
{
  "effortLevel": "low",
  "modelSettings": {
    "claude-opus-5-5": {
      "effortLevel": "high"
    }
  }
}
```

The behavior is intended. `modelSettings` holds a saved level for each model, and a model's `effortLevel` there takes precedence over the top-level `effortLevel` in the same settings file. Claude Code writes such an entry when a level is saved as the default with `/effort`, so she may not have typed it herself.

To remove the exception, she runs `/effort auto` while using Opus 5.5, which clears that entry's level and leaves the top-level value in place.